**Q: When I patch a bug locally in the Anthropic C# SDK, how do I tell whether the real cause is somewhere upstream?**

The repository's CLAUDE.md separates two kinds of upstream bug and says both are worth flagging as such even when a local patch lands first. The first kind is a real API response that the SDK's generated types can't deserialize or validate, such as a missing "required" field, an unknown enum member or a nullability mismatch. That points at the OpenAPI spec from which the types are generated. The second kind is broken generated infrastructure: retries, SSE parsing, serialization or disposal. That points at the code generator, and fixing it there fixes every SDK.